Every Monday, Claude assembles a restocking summary for a chain of pet-supply shops, and managers read it and ask follow-up questions from their phones. The developer who set it up gave the recurring job a vague title, guessing that titles were stored differently from the results.

The vague title isn't needed for that reason. On Claude Enterprise, customer-managed encryption keys (CMEK) let the organization's own key encrypt its data, and that includes scheduled tasks in the unified Claude experience, the interface that brings chat and Cowork together. For each scheduled task, the key encrypts the name, the instructions, and the content of its runs.

The managers' follow-up conversations are covered too. Chats in the unified Claude experience are encrypted with the organization's key on the web, in Claude Desktop, and in the mobile apps.